Collecting a Claude apps gateway's security record means piping its stderr into a log aggregator. Two kinds of output arrive there. Human-readable lines prefixed with `[gateway]`, reporting on boot, warnings, and upstream errors, are the operational logs. Single-line JSON objects, each describing one security-relevant event, are the audit events. Both streams share stderr.